A security name or note copied from a pasted or uploaded holdings list may start with `=`, `+`, `-` or `@`. In a spreadsheet export it must be stored as text and never as a formula, and two methods are allowed: a leading apostrophe, or the explicit string type of the writer producing the file. Anthropic's Claude for Financial Advisors plugin sets this requirement for the Excel export of its portfolio-rebalance-review skill.